# Troubleshooting: `Raw mode is not supported` while installing Claude Code

**Symptom.** The Claude Code install fails with an error containing `Raw mode is not supported`.

**Cause.** The organization has server-managed settings that include changes needing security approval. Claude Code versions before 2.1.246 try to show the approval dialog during `claude install`, and that dialog needs a terminal on standard input (stdin). A command such as `curl -fsSL https://claude.ai/install.sh | bash` runs the installer from a pipe, so stdin is the pipe instead of a terminal and the install fails.

**Behavior from v2.1.246.** Neither `claude install` nor `claude update` shows the dialog. The command uses the settings that were last approved, and Claude Code presents the dialog in the next interactive session.

**Fix.** Run the installer for the platform again.

macOS or Linux:

```bash
curl -fsSL https://claude.ai/install.sh | bash
```

Windows PowerShell:

```powershell
irm https://claude.ai/install.ps1 | iex
```

The rerun gets past the error because the script executes the `install` command of the latest release, even when it is asked to install an older version. Afterwards, `claude --version` prints the version that the rerun installed.

**Exception.** Some organizations have a startup configuration that waits for the settings fetch, for example by setting `forceRemoteSettingsRefresh`. Under such a configuration the approval dialog still appears during `claude install` and `claude update`, including on v2.1.246 and later. An install run from a pipe therefore still fails, and rerunning the piped command doesn't clear the error.